A `431` error on every request after a developer signs in to the Claude apps gateway means the request headers total more than the gateway accepts. The session token travels in the `Authorization` header of each request, and it lists the developer's groups from the identity provider (IdP). For a developer who belongs to many IdP groups, that list can push the headers past the limit.